`reason` is an optional field on the `claude_plugin_downloaded` activity in the Claude Compliance API, and it explains why a plugin download was recorded. It is `user_action` when the member explicitly installs, updates or downloads the plugin. It is `first_delivery` when a fetch creates the member's install record for the plugin, either through a background sync of a plugin distributed to them or through their own first install. The third value is `unspecified`. A member's own first install produces both records.

```json
{
  "type": "claude_plugin_downloaded",
  "reason": "first_delivery"
}
```

The fragment shows only two of the activity's fields.